**`quiet_steps` and `reminders`: when they reset**

`quiet_steps` and `reminders` are the two counters in Anthropic's Python loop for reminding a quiet Claude agent, a beta pattern that runs with thinking `display` set to `"updates"` (header `thinking-display-updates-2026-08-18`). Both depend on a flag, `spoke`, which becomes `True` when the response has a `text` block with non-empty `text` or a `thinking` block with non-empty `thinking`. If Claude spoke, both counters return to 0. If it didn't, `quiet_steps` grows by one.

```python
if spoke:
    quiet_steps = reminders = 0
else:
    quiet_steps += 1
```